**Checking mounts and replacing a GitHub token mid-session**

A developer may need to see which GitHub repositories a live agent session has mounted, or swap the token that one of them uses. Claude Managed Agents (beta) permits both after session creation, so a token change does not call for a new session. The operations act on the session's repository resources: list the resources to find the repository, then update its `authorization_token` to rotate the credential.